On the second round of a solar installer's monitoring assistant, the outgoing message contains inverter readings that were already sent in round one. The list that gathers the readings is defined once, at the top of the file.

When `claude-opus-5-6` makes parallel tool calls through the Claude API, a response can hold several `tool_use` blocks, each a request to run a tool. The answers are `tool_result` blocks, one for each request in that response, so the list has to start empty on every pass of the `while` loop. In Python:

```python
while response.stop_reason == "tool_use":
    tool_results = []
    for block in response.content:
        if block.type == "tool_use":
            result = run_tool(block.name, block.input)
            tool_results.append({
                "type": "tool_result",
                "tool_use_id": block.id,
                "content": json.dumps(result),
            })
    messages.append({"role": "assistant", "content": response.content})
    messages.append({"role": "user", "content": tool_results})
    response = client.messages.create(
        model="claude-opus-5-6", max_tokens=1024, tools=tools, messages=messages,
    )
```

`run_tool` is the installer's function for querying an inverter.